# Briefing for Contributors Who Touch tfcompat

Contributors to anthropics/terraform-provider-anthropic meet `tfcompat`, the tool that compares provider builds for breaking changes, in several situations.

**Setting up a comparison.** A run needs Go, Terraform 1.15.0 or later, and another checkout of the provider. At the repository root:

```sh
git worktree add ../old origin/main
go run -C tools/tfcompat ./cmd/tfcompat -seeds "$PWD/tools/tfcompat/seeds.json" "$PWD/../old" "$PWD"
```

**Editing attribute descriptions.** Descriptions are one of the places `tfcompat` gets its test values. Deleting such a value from a description can leave a path `uncovered`, meaning untested, and the effect shows up in the next pull request. The tfcompat README's advice is to run the changed checkout against itself to check.

**Extending the tool.** `go test ./...` runs the mutation table in `tfcompattest/toy_test.go` against the small provider in `internal/toy`. A row in that table describes one change and lists the findings it must produce. Whenever the tool starts catching a new class of break, add a row for it. Expect the tests to take about a minute. They require Terraform 1.15.0 or later, and they skip when `terraform` is missing from your `PATH`, so a run without Terraform installed has not exercised the table.

**Reusing the cases elsewhere.** The `tfcompattest` package can run the same cases against any plugin-framework provider from that provider's own Go tests. Add a `require` and a `replace` for the module, and model the test on the example in `tfcompattest/kit.go`.